**How scripted Claude Code cloud sessions sign in**

A self-hosted environment (public beta on Team and Enterprise plans) runs Claude Code cloud sessions on a runner image that your organization builds and maintains. A CI smoke test for that image uses two commands: `claude -p ... --environment` creates a session on the environment, and `claude -p ... --cloud` sends a follow-up to an existing session. Both authenticate with a claude.ai OAuth token. Neither accepts an API key such as `sk-ant-xxxxx`.

The token comes from an interactive login. On a long-lived CI host, meaning a machine that persists between jobs, someone runs this command once on the machine that executes the test script, signing in with a dedicated user account for automation:

```bash
claude auth login
```

Where the token ends up depends on the operating system:

| Host | Token location |
|---|---|
| macOS | OS keychain |
| Linux | `~/.claude/.credentials.json` |
| Windows | `~/.claude/.credentials.json` |
| macOS where the Keychain can't be written | `~/.claude/.credentials.json` |

The last row is typical of an SSH session, where the login Keychain stays locked.

Two lifetimes govern this sign-in. The access token is short-lived, and the CLI refreshes it automatically, so individual jobs need no attention. The refresh-token grant underneath it is capped at 30 days from the initial login, and automatic refreshing doesn't lift that cap. Before the login's earliest end date, a person has to run `claude auth login` interactively on that same host again.